**Q: I raise the thinking budget for harder questions mid-conversation, and my prompt cache hits disappear. The messages are identical, so is the budget really to blame?**

Yes. With extended thinking on the Claude API, changing `budget_tokens` makes cached messages miss, and it can make cached tools and system prompts miss too. A conversation on Claude Sonnet 4.6 with a cache breakpoint in the first message shows the pattern. The first request, with a budget of 4,000, wrote 1,370 to the cache and read 0. The second kept 4,000, wrote 0, and read all 1,370. The third raised the budget to 8,000, read 0, and wrote 1,370 again. Holding the budget constant across a conversation avoids this cause of misses.